**Doesn't every request have to end with a user message? My framework adds one automatically, even after `pause_turn`.**

Not after `pause_turn`. When the previous `stop_reason` was `pause_turn` and a server tool is still waiting (its `server_tool_use` or `mcp_tool_use` block has no result block), an added user message keeps the tool from running. The Claude API then returns `was found without a corresponding ... block`. Remove that message so the request ends with the paused response as an `assistant` message:

```text
user:      original question
assistant: paused response   (last message in the request)
```

Read the end of the error first. If it says ``but no `<name>` tool was provided`` or `is not available after the last message`, the cause is a missing tool definition instead.